**Comparing lifetimes: Zoom JWT signatures and ZAK tokens**

A Zoom meeting bot can hold two time-limited credentials, and their timing works differently. The bot authentication reference in the Zoom plugin (Anthropic's knowledge-work-plugins repository) describes both.

**The JWT signature** is a JSON Web Token that authenticates the application to the Meeting SDK, and its times are written into the payload. The plugin's Node.js example builds it with the `jsrsasign` library, calling `KJUR.jws.JWS.sign('HS256', header, payload, sdkSecret)` with the header `{ alg: 'HS256', typ: 'JWT' }` and the payload each passed through `JSON.stringify`. The payload fields are `sdkKey` (the SDK Client ID), `mn` (the meeting number), `role`, `iat`, `exp` and `tokenExp`. In that basic version, `iat` sits 30 seconds in the past, `exp` falls 2 hours after `iat`, and `tokenExp` has the same value as `exp`.

Zoom requires `exp - iat` to be at least 2 hours. To get a short-lived token under that rule, the reference recommends backdating `iat` and generating the token just before joining:

```javascript
const iat = Math.floor(Date.now() / 1000) - 7200;  // 2 hours in past
const exp = Math.floor(Date.now() / 1000) + 10;    // 10 seconds from now
```

The 10-second expiry serves security, while the backdated `iat` keeps the required gap.

**The ZAK token** (Zoom Access Key) proves that a bot or app is authenticated as a specific Zoom user. It comes from the Zoom REST API, and it is short-lived, with a configurable TTL (time to live) that is typically 1-2 hours. Zoom checks its expiry only at join time. A bot already in a meeting therefore stays connected even if its ZAK expires.